The head of an infrastructure team has set up routine operations in Port so that developers can carry them out without filing a ticket. Now the developers want to start those operations from a conversation with Claude, and she asks whether they would still run under controls.

The Claude marketplace listing for the Port IO plugin speaks to her concern. It says that users can "Execute governed self-service actions and workflows with built-in guardrails." Self-service here means the developers run the operations themselves, and the words "governed" and "built-in guardrails" are the listing's own claim about how those runs are controlled. The plugin's tagline makes the same point with "safely run actions." Among the plugin's tools, `list_actions` and `run_action` are named for listing actions and running one. Port IO is added from claude.com/marketplace/plugins/port-io.